**Questions and answers about Bitpanda's plugin for Claude**

*Where is it found, and under what name?*
The Bitpanda Claude Plugin is listed in the plugin marketplace on claude.com. Its heading is "Bitpanda" and its tagline reads "Build with Bitpanda".

*What does the plugin say that it lets Claude do?*
In the words of its listing, the plugin "provides skills that enable the assistant to analyse your portfolio, monitor live crypto markets, query account data, track asset prices, and evaluate trading performance on Bitpanda." Three of these items concern portfolio analysis, account data queries and the evaluation of trading performance. The other two concern the market, namely the monitoring of live crypto markets and the tracking of asset prices.

*How many tools does it list?*
The Bitpanda Claude Plugin lists twelve tools. In the marketplace's order, they are:

```
get_portfolio_history
get_portfolio_holdings
get_ticker
list_assets
list_available_currencies
list_operation_history
get_api_key_info
get_crypto_asset_networks
get_margin_leverage_multipliers
list_cards
list_card_transactions
list_earn_configs
```

*Why might a count of the bullet points give eleven?*
The last bullet in the marketplace entry holds two tools, written as "list_card_transactions and list_earn_configs". Ten bullets with one tool each, plus that pair, make twelve tools in eleven bullets.

*Which tool names go beyond portfolios and prices?*
Several identifiers name other subjects. An API key appears in `get_api_key_info`, margin leverage in `get_margin_leverage_multipliers`, cards in `list_cards` and `list_card_transactions`, currencies in `list_available_currencies`, and networks in `get_crypto_asset_networks`.